**`--environment-secret-file`**

The `--environment-secret-file` flag gives a Claude Code self-hosted runner the path of a file holding the secret it starts with. For runners behind the self-hosted Agent Proxy (public beta), that secret must never be placed in a command's arguments, whether encoded or not. A file path in arguments is acceptable. With on-demand runners, the orchestrator deletes the file named in `CLAUDE_RUNNER_WORK_ORDER_FILE` as soon as the `spawn-runner` hook exits, so the hook has to copy the file first.